# Error-handling notes: three rejections for a marked image

A client that sets `"transformations": { "oversized_image": "error" }` on image blocks in Claude Messages API requests asks for a rejection in place of a server-side resize. Its handler should tell three messages apart.

**A resize message that starts with a position.**

```text
messages.0.content.0: image dimensions 1920x1080 exceed the maximum image size of a model named on this request and would be downsized to 1456x819; scale the image to at most 1456x819 or set the image's oversized_image setting to "downsize"
```

This 400 `invalid_request_error` gives the current dimensions and the largest that fit. The prefix appears only for embedded base64 images. Scale that block to the stated target and resend.

**The same text with no prefix.** The failing image came by URL or file ID and was examined after its bytes were fetched. The message does not say which image failed, so a handler can't read an index from it.

**A message that the source dimensions could not be determined.** This replaces the resize text, so it offers no target size. The API refuses a marked image it can't measure, which keeps the rule intact that nothing set to `"error"` reaches the model resized.

The target should be read from each error and not hard-coded, because it depends on the models involved. It is the biggest size, at the image's own aspect ratio, that every model named on the request will take. The 1920×1080 image above is too large for a standard-tier model yet fits the high-resolution tier. With the server-side fallback beta, no mode serves a marked image resized.